A project coordinator picked a status-report skill from her new Claude plugin. The skill loaded without complaint, yet the report contained nothing from the team's ticket tracker.

Loading and reaching a service are separate things. Skills are instructions Claude follows, and a plugin's skills load whether or not any of its connectors are connected. A connector is what gives access to an external tool or data source, and a skill that relies on a connector's service can't reach it until that connector shows **Connected**.

She opens the plugin from claude.ai/customize/plugins/yours, finds the tracker under **Connectors**, and connects it. On a Team or Enterprise plan, an Owner adds the connector for the organization first. Any skill or command that depends on a connector needs this done before she runs it.